**Questions and answers about Cobrief in the Claude marketplace**

*Which address does the Cobrief connector reach?*
It connects to mcp.cobrief.com. The Claude marketplace on claude.com gives this address beside the connector's name in the "What's included" part of the Cobrief listing.

*Are the plugin and the connector the same thing?*
They share a name but sit at different levels. The plugin is the marketplace entry, and the connector, also called Cobrief, is the component included in it that links to the outside address.

*What would someone use the plugin for?*
According to its marketplace listing, Cobrief lets users do two things: search European procurement data, and manage their tender pipeline, that is, the contract bids they are pursuing.

*Which region does the search cover?*
The listing describes the procurement data as European. A supplier looking into purchasing in Europe matches the stated scope.

*How do the two web addresses differ?*
The page at claude.com/marketplace/plugins/cobrief is where the plugin is presented to users, with an "Add to Claude" link that opens in a new tab. The host mcp.cobrief.com is what the included connector connects to.